Nothing personal should enter an AI governance practice profile unless the user types it or approves it. Under that rule, prior sessions, user memory, personal Claude history, unrelated conversations and the CLAUDE.md in the home directory are all off limits as inputs. Even a company name given earlier in the same conversation calls for a question before use. Anthropic's ai-governance-legal plugin (claude-for-legal repository) sets these instructions for Claude in its `cold-start-interview` skill, leaving typed answers and explicitly shared documents as the only material for the fresh profile.